**Q: I'm using the recommended relay instructions with the TypeScript MCP server for Claude Managed Agents. My understanding is that a timeout is handled differently from the other non-finished statuses. Is that right?**

Yes. The relay-mode Project instructions from the anthropics/claude-quickstarts MCP server quickstart, which tell the chat-side Claude to forward messages to a backend agent, split the results of the `wait_for_idle` tool. When it returns `status: "timeout"`, the frontend Claude should tell the user that the agent is still running and offer to keep waiting. When it returns any status other than `"idle"` or `"timeout"`, the frontend should tell the user that the turn stopped early and give the status. A `refusal` or `terminated` result, for example, is reported by name as an early stop.